No API keys need to be managed when connecting Claude to a company's Payhawk spend management. The connection is made through OAuth instead, using the person's own Payhawk login, and it works only for someone who has an active Payhawk account. This is the setup described for the Payhawk plugin in the Claude marketplace.